When PyMongo raises `pymongo.errors.ConnectionFailure` while the client is being created in the Claude and MongoDB RAG notebook (Claude Cookbook, March 2024, Python), the error is caught and printed, and the caller receives `None`. Otherwise the caller gets `pymongo.MongoClient(mongo_uri)` and uses it to pick the `tech_news` database and its `hacker_noon_tech_news` collection. The helper that handles both outcomes is `get_mongo_client`.

```python
def get_mongo_client(mongo_uri):
    """Establish connection to the MongoDB."""
    try:
        client = pymongo.MongoClient(mongo_uri)
        print("Connection to MongoDB successful")
        return client
    except pymongo.errors.ConnectionFailure as e:
        print(f"Connection failed: {e}")
        return None

mongo_client = get_mongo_client(mongo_uri)
DB_NAME = "tech_news"
COLLECTION_NAME = "hacker_noon_tech_news"
db = mongo_client[DB_NAME]
collection = db[COLLECTION_NAME]
```